The web fetch tool's `citations` option starts out disabled in the Claude Messages API. Web fetch is the tool that retrieves webpages and PDFs for Claude. Setting the option's `enabled` field to `true` allows Claude to cite specific passages of the documents it retrieved. The web search tool works differently, since its citations are always on. In Claude Managed Agents, the web fetch tool comes without `citations`.

```json
{
  "type": "web_fetch_20250910",
  "name": "web_fetch",
  "citations": { "enabled": true }
}
```